**Troubleshooting: no citations feature in a Claude Managed Agents build**

*Symptom.* A policy-lookup assistant built on Claude Managed Agents is supposed to return the exact handbook passage behind each claim, and the team cannot get Claude's citations feature to work there.

*Cause.* Managed Agents does not offer citations. The feature, in which the API attaches supporting passages from supplied documents to Claude's answer, is delivered through the Messages API, and `/v1/messages` is the endpoint it applies to.

*What will not help.* Switching models leaves the problem in place. Citations are available on every model through the Messages API, so the missing piece is the API surface and the model choice plays no part.

*Fix.* Send the question that needs sources as a Messages API request with citations enabled on the document block. With the Anthropic Python SDK on the Claude API:

```python
client = anthropic.Anthropic()

response = client.messages.create(
    model="claude-opus-5-6",
    max_tokens=1024,
    messages=[
        {
            "role": "user",
            "content": [
                {
                    "type": "document",
                    "source": {
                        "type": "text",
                        "media_type": "text/plain",
                        "data": "The office opens at nine. Visitors sign in at the desk.",
                    },
                    "title": "Handbook",
                    "citations": {"enabled": True},
                },
                {"type": "text", "text": "When does the office open?"},
            ],
        }
    ],
)
print(response)
```

*How to confirm.* With citations enabled, the response is split into several text blocks. Blocks that carry a supported claim include a `citations` list, and each entry in that list has a `cited_text` field with the passage taken from the document.